API response formatting is a use case for structured outputs, the stable Claude Platform feature in which Claude's reply follows a JSON schema that accompanies the request. The developer describes the response body as a schema, for instance one with `status`, `data`, `errors` and `metadata` fields, and asks a supported model such as `claude-opus-5-6` to write the response. The answer comes back in the format that the schema describes, so it has the layout of an API-ready body.